**Finding the Java release with claude-opus-4-7, token budgets and user_profiles**

Token budgets and user_profiles entered Anthropic's Java library on the same date as the model claude-opus-4-7, which was 2026-04-16. A developer tracing when any one of these three first appeared ends up at the same place: release 2.26.0 of the Anthropic Java SDK.